Maria runs a small candle business, and reordering wicks and jars eats part of her week. She'd like an assistant that handles the checkout once she has said yes to an order, so she doesn't have to type in payment details herself.

Shop Pay in Claude Duet fits this. Shop Pay is Shopify's wallet, and once it's connected, Claude Duet can pay for purchases that Maria approves. Claude Duet is a research preview for Pro and Max plans in the US, and Shop Pay is available only there for now, not in Claude, Cowork, or Claude Code.

Maria makes the connection inside Claude Duet: she selects her avatar, selects the option to connect payments, chooses Shop Pay, then signs in to her Shop Pay account and approves access. If a site blocks Claude Duet from paying, she may need to finish that purchase herself.